A growth analyst at an online pet-food shop is asked on Monday morning whether the Instagram budget performs better on phones or desktops, and at which hours. She wants current numbers rather than an old export.

Lena, a Claude marketplace plugin by Extuitive, reads performance figures live from Meta Insights, according to its listing. The metrics it names are spend, ROAS (return on ad spend), CPA (cost per acquisition), CTR (click-through rate), conversions and purchase value. These can be read at four levels: account, campaign, ad set or ad. The listing gives seven breakdowns: age, gender, country, placement, device, hour and dynamic creative asset. For her question, the analyst can ask for ROAS and CPA at campaign level, broken down by device and then by hour.